A subagent policy in a Claude Opus 4.8 prompt tells a coding agent when to delegate work to helper agents and when to keep it. The toy example below covers both directions. Its first rule holds back delegation for work that fits in a single response, and its second asks for several subagents in one turn when the work fans out.

```text
Do not spawn a subagent for work you can complete directly in a single response (e.g. refactoring a function you can already see).

Spawn multiple subagents in the same turn when fanning out across items or reading multiple files.
```